Page size and multi-ID inputs are two tool-design choices that affect how many calls a heavy Claude API agent task takes. A tool that returns bigger pages, or that accepts several IDs at once, delivers more per call, so the task finishes in fewer calls. Each call saved is one less time-to-first-token wait. The costs are more input tokens and faster context growth, which have to be weighed against the reduction.